**Noise in Anthropic's cache duration measurements**

Anthropic's cost comparisons of prompt cache strategies on Claude Sonnet 5.5 use about three sessions per setup, and they are noisy. The keep-alive setup, which refreshes the 5-minute cache during pauses, sends no extra requests when there are no pauses, so it then matches the plain 5-minute setting. Even so, the two differed by as much as 23% within a single run. A difference of a few percent in a three-run average is therefore not a clear effect.